Every time Lars starts a feature, he switches Claude Code to Opus to think through the design, then switches by hand to Sonnet to write the code. He often forgets the second switch.

The `opusplan` model alias automates this routine:

```
/model opusplan
```

In plan mode, it uses `opus` for complex reasoning and architecture decisions. In execution mode, it automatically switches to `sonnet` for code generation and implementation. On the Anthropic API those aliases resolve to Opus 5.6 and Sonnet 5.6.

There is one limit for long sessions. Plan mode uses `opus` only up to 200K tokens of conversation, and past 200K tokens it uses `sonnet` too. When Lars crosses that line and wants to plan with `opus` again, he runs `/compact`.